**Resolving a conflict between JVM properties and tracing environment variables**

In a conflict over Anthropic Java SDK tracing configuration, the environment variable loses to the JVM system property. A value exported in the environment can therefore be overridden by a property set on the Java process, which makes properties worth checking when an environment change seems ignored. Three names carry this precedence:

- `anthropic.openTelemetry`
- `anthropic.openTelemetryTracesContentMode`
- `anthropic.openTelemetryTracesMaxContentBytes`